Before any of its skills tells a user to loop in someone above them, the plugin consults a governance team and escalation matrix. That matrix depends on where the user practices, so setup asks about it a single time near the start. Five answers are offered: in-house; midsize or large firm; solo or small firm without a hierarchy; government, legal aid or clinic; or a practice fitting none of those. This is the practice setting question in the `cold-start-interview` skill of ai-governance-legal, a plugin in Anthropic's claude-for-legal repository.